# Design note: where tools and prompts recur in the Vertex AI course

In the Claude Academy course "Claude with Google Cloud's Vertex AI", the words "tools" and "prompts" turn up in several modules. This note sorts out which lessons belong where.

## Tools appear in three modules

"Tool use with Claude" is the module devoted to the subject. Its lessons cover tool functions and tool schemas, how to handle message blocks, how to send tool results, multi-turn conversations with tools and the use of multiple tools. The batch tool, tools for structured data, the text edit tool and the web search tool each get a lesson there as well.

"Model Context Protocol", the module on the open standard known as MCP, returns to the topic with a lesson on defining tools with MCP. Around it are lessons on MCP clients, the server inspector, implementing a client, and defining and accessing resources.

"Agents and workflows" includes a lesson named "Agents and tools". That module also teaches parallelization workflows, chaining workflows and routing workflows, along with environment inspection and workflows versus agents.

## Prompts as writing technique and as an MCP topic

A learner who wants to write better prompts should go to "Prompt engineering techniques", whose lessons are about being clear and direct, being specific, structuring a prompt with XML tags and providing examples. The lessons "Defining prompts" and "Prompts in the client" are not part of that module. They belong to "Model Context Protocol".